**Worked example: "What repositories do I have?" with Claude and a GitHub MCP server**

This trace follows one question through an application that uses Claude with the Model Context Protocol (MCP). The participants are the user, the application's server, the MCP client (the bridge to MCP servers), an MCP server for GitHub, Claude and GitHub.

1. The user submits "What repositories do I have?" to the application's server.
2. The server needs to know which tools it can send to Claude.
3. It asks the MCP client for the available tools.
4. The client sends a `ListToolsRequest` to the MCP server and receives a `ListToolsResult`.
5. The application's server sends Claude the user's query together with those tools.
6. Claude decides that it needs to call a tool to answer the question.
7. The application's server asks the MCP client to run the tool Claude specified.
8. The client sends a `CallToolRequest`, and the MCP server makes the actual GitHub API call.
9. GitHub responds with repository data, which returns through the MCP server as a `CallToolResult`.
10. The application's server passes the tool results to Claude.
11. Claude writes a final answer from the repository data.
12. The application's server delivers that answer to the user.

Tool discovery (steps 2 to 4) finishes before the first request to Claude. The application's server contacts Claude twice, first with the query and tools and later with the tool results. The GitHub API call comes from the MCP server.